**Q: We reach Claude through something other than Claude Platform. Can I follow the same customer bucket and key steps for EFS?**

Don't assume so. The procedure for connecting a bucket and key that your customer holds under Enterprise Frontier Safeguards (EFS) lists Claude Platform as a prerequisite. That applies to both of its routes, the Connect storage dialog box in the Claude Console and the Admin API call `POST /v1/organizations/external_storage`. If you're on another platform, begin with the EFS availability information instead of working through the Claude Platform steps.